A developer who wants the smallest React setup for joining a Zoom meeting through Component View, leaving extra layout, state and event handling for later, is the intended reader of one Meeting SDK for Web example in the Zoom plugin. By its own description it offers a minimal "get it to join" shape to build on. That file is the Component View (React) example, `component-view-react.md`, kept under `partner-built/zoom-plugin` in Anthropic's knowledge-work-plugins repository on GitHub.